**CIMD and DCR support for Claude custom connectors**

Client ID Metadata Documents (CIMD) and Dynamic Client Registration (DCR) are two mechanisms through which Claude can identify itself to an OAuth authorization server with no client registered in advance by the customer. A developer building a remote MCP server for Claude should support one of them on the authorization server. With CIMD or DCR in place, customers who add the server by URL as a custom connector can connect without first registering a client with the developer.